**Q: I have no idea what numbers to enter for our first pooled budget in Claude Enterprise. Should I just estimate what the team will need?**

Use last month's actual spend instead of an estimate. For a pooled group budget (a group's shared monthly amount, in beta on Claude Enterprise plans), a good starting point is about three times last month's group spend. For the member monthly limit, start at about three times the top spender's spend.

Editing limits for a group suggests these numbers automatically. You can verify them in Analytics: filter the members table to the group and add up the spend to get the group total, then sort that table by spend, and the first row is the top spender.